`/rooms/tags` is the Zoom Rooms API path for the collection of Zoom Room tags. A `GET` request lists all Zoom Room tags and has the operation ID `listZoomRoomTags`. A `POST` request creates a new Zoom Rooms tag and has the operation ID `createZoomRoomTag`.

```
GET  https://api.zoom.us/v2/rooms/tags
POST https://api.zoom.us/v2/rooms/tags
```

The Zoom plugin's `rooms.md` reference in anthropics/knowledge-work-plugins groups both under Zoom Rooms Tags.